One million tokens of context and a maximum output of 128K tokens are two limits that matter when sizing requests after a move from Claude Sonnet 4.6. The first bounds the text the model can handle at once, and the second bounds the length of its response. Anthropic gives these two figures for Claude Sonnet 5 (`claude-sonnet-5`).